**Q: I tried the Claude Code reference dev container and liked it. How do I get that setup into my own repo?**

Copy the `.devcontainer/` directory from the `anthropics/claude-code` repository into your repository. Then adjust the Dockerfile for your toolchain, since that file defines the base image and development tools. The copied configuration is a working example, not a maintained base image.

If your project already has a dev container, there is a second route: leave your setup in place and add only the Claude Code Dev Container Feature, which installs Claude Code into any dev container. The feature always installs the latest Claude Code release, and none of the reference files are required when you use it.